Olek has written four checks for his game studio's tools repository and is unsure when each should fire. Some matter occasionally, one belongs to a single task, and others should follow one another or greet incoming code.

Delba de Oliveira's July 22, 2026 article on Claude Code says to match the check to where it runs. A verification loop, in which Claude checks and attempts to fix its work, can kick off in four ways: standalone, embedded, chained, or tied to a PR.

A standalone skill is invoked deliberately after the artifact exists, which suits his occasional checks. An embedded check fires automatically as part of the skill that produces the work, which suits the single-task one. In a chain, one skill calls another at its end. For pull requests, a GitHub Actions job can invoke Claude with a verification skill on every push or PR.